**I run wet-lab experiments all day and have honestly never used an AI tool. I assume Claude Academy's AI Fluency for Scientists is really for bioinformatics people who code?**

That assumption is too narrow. AI Fluency for Scientists (beta) on Claude Academy is meant for working scientists in the life sciences, and it names three kinds: bench, computational and clinical. Someone doing wet-lab work fits the bench group just as directly as a bioinformatician fits the computational one. Your lack of background isn't a barrier either, because the course requires no AI experience.